At a bike-rental company, a support lead with the user role maintains notes for the help desk agent built on Claude Managed Agents. Signed in at his terminal, he can update the notes through Terraform, but he can't even read the agent's skill.

Both results match how the Anthropic Terraform provider treats logins on the Claude API, where a login acts with the person's own role. Memory stores and memories (`anthropic_beta_memory_store` and `anthropic_beta_memory`, which call a beta API) require no developer role. Skills (`anthropic_skill`) are stricter: a login needs at least a developer role, and that applies to reading as well.

Swapping the login for his personal key scoped to the workspace won't get around this. Such a key is limited by its owner's role too, including on skills and on reading environments. To work with the skill, he needs at least a developer role.